**When the MCP Inspector declines to open a link from a server**

If an MCP server under test asks for a link to be opened and the link is neither an `http` nor an `https` address, version 2 of the MCP Inspector will not open it and displays why. Only those two schemes pass, because the Inspector regards what an unvetted server sends as hostile. This rule governs URL elicitations, so a server author testing that feature with the Inspector should send `http` or `https` URLs.